**Q: Heard prompt caching got 50% cheaper. Reads and writes? All models?**

Reads only, and the change was for Claude Sonnet 5.5. On October 7, 2026, the price of prompt cache reads on that model dropped from $0.20 USD to $0.10 USD per million tokens. As a multiple of the base input price, that is 0.05x where it had been 0.1x.

Cache writes kept their price, and so did everything else. Ten million cache read tokens on Claude Sonnet 5.5 went from $2.00 to $1.00. Don't copy the rate to other models: the price of a cache read differs by model, so look up each one you use.